Last week a newsroom developer rolled a style-checking plugin back to an older version after its content scan withheld it. Today she uploaded the corrected files and the scan passed, yet editors still get the old behavior.

The rollback itself explains this. In the Plugins API on Claude Platform, setting `served_version_id` to an earlier version, which she could do because the plugin is organization-owned and in a `manual` marketplace, pins the plugin permanently. On a pinned plugin, a fixed version is served only when someone explicitly chooses it, so uploading is not enough.

To deliver the correction, she confirms that the new version's scan reads `pass` or `warn` and then sets `served_version_id` to that version. Because the pin is permanent, the newsroom's release routine needs to include this choice from now on.